Aurora, the read-only connector between Claude and Consilio, offers what its Claude marketplace listing calls "AI-powered investigations." According to the listing, these let Claude follow an answer across matters, workspaces and documents within a single conversation. The listing adds two details about how they work: ambiguous queries are automatically narrowed to the right context, and every record comes with a direct source URL as its citation.